**Retrying an uncertain credential creation in Claude Tag**

Sometimes a request to add a credential to a Bundle ends without confirmation either way: the credential may have been saved, or it may not. Sending the identical request again is the right response, and it adds no duplicate credential. In the Claude Tag API, a beta for Claude Enterprise organizations only, this situation arrives as HTTP `503`, unlike most credential errors, which use `400`. You can recognize it by the error code `create_outcome_unknown` in `error.details.error_code`.